Before a tutoring platform shows students a quiz widget from a partner's server, its security engineer wants to look at the markup. She doesn't want her first sight of it to come when it is already on screen.

MCP Apps, the optional UI extension to the Model Context Protocol (MCP), addresses this through predeclared templates. In SEP-1865 (created 2025-11-21, Final), a server declares its UI ahead of time as a resource with a `ui://` URI, and tools reference it via metadata. One of the listed security mitigations follows from that: hosts can review HTML content before rendering it.

The tutoring platform is the host here, so it can examine the partner's quiz template first and render it afterward. This is one mitigation among four, alongside iframe sandboxing, auditable messages and user consent. Authoritative requirements live in the current specification.